# Code review: a client-side tool dispatcher for a Claude API agent

The Python code below is shortened from the claims-adjuster agent in the Claude Cookbook's Cost Optimization guide (August 9, 2026). `CLAIMS` is a dict of wide claim rows keyed by claim ID.

```python
import json

_FRAUD_COLS = ("siu_score", "indicators", "fraud_note")

TERMINAL = {
    "approve_claim": "APPROVE",
    "deny_claim": "DENY",
    "route_to_supervisor": "SUPERVISOR",
    "refer_to_siu": "FRAUD",
}

def _slice(cid, cols):
    return json.dumps({k: CLAIMS.get(cid, {}).get(k, "") for k in cols})

def execute_tool(name, args):
    cid = args.get("claim_id", "")
    if name in TERMINAL:
        return json.dumps({"recorded": name, **args})
    if name == "check_fraud_signals":
        return _slice(cid, _FRAUD_COLS)
    if name == "read_manual":
        return _manual_section(args.get("section", ""))  # one manual section as text
    return json.dumps({"tool": name, "args": args, "result": "ok"})
```

**Single entry point.** Every tool call that Claude makes runs in the application through `execute_tool`. It branches on the name and always hands back a string, either JSON or plain text.

**Scoped payloads.** `check_fraud_signals` returns three columns, not the whole claim row. The claim, policy and history tools have column tuples of their own, so each result holds only the fields relevant to that tool.

**A clear ending.** Terminal tools are the four that close a case. The system prompt instructs Claude to finish each adjudication with exactly one of them, and the agent loop watches the `TERMINAL` dict, which also translates the tool name into a verdict label. The dispatcher simply echoes the call under `"recorded"`.

**Manual lookup.** The `_manual_section` helper behind `read_manual` cuts one section out of a long Markdown manual, matching a number such as '6' or '5.2' or a keyword from a title. A failed match yields "No matching section" plus the top-level headings. Note that this branch exists in the dispatcher, while `read_manual` is not among the 12 tools the unoptimized agent declares.